A medical writer wants a chance to read the drafted study sections before they are joined into one final document.

The clinical-trial-protocol skill in Anthropic's anthropics/healthcare GitHub repository builds in that pause. After Step 4, which writes protocol sections 9-12, completes successfully, the skill tells Claude to stop, display the Protocol Completion Menu and wait for the user's selection before proceeding. Claude is to show the exact menu and not improvise or create alternative options. The choices read:

```
1. 📄 Review Protocol in Artifact - click on the .md file above

2. 📄 Concatenate Final Protocol (Step 5)

3. ⏸️  Exit and Review Later
```

The writer picks option 1, under which Claude is to pause, let her open the section files and wait for further instruction. Option 2 runs Step 5, and option 3 exits with the sections saved.